**Code review: a research agent's web tool configuration**

This pull request creates an agent in Claude Managed Agents with the Python SDK:

```python
client = Anthropic()

agent = client.beta.agents.create(
    name="Research Agent",
    model="claude-opus-5-6",
    tools=[{
        "type": "agent_toolset_20260401",
        "configs": [
            {
                "name": "web_search",
                "allowed_domains": ["https://arxiv.org", "*.example.com"],
                "blocked_domains": ["ads.example.com"],
            },
            {
                "name": "web_fetch",
                "blocked_domains": [],
                "max_content_tokens": 0,
            },
        ],
    }],
)
```

The call will not succeed. Web tool settings are validated when an agent is created or updated, and again when a session create or update supplies `tools`. Format and limit violations come back as a 400 `invalid_request_error`.

1. **Both lists on `web_search`.** An entry takes `allowed_domains` (the only reachable hosts) or `blocked_domains` (unreachable hosts), never the two together. The error includes `Only one of allowed_domains or blocked_domains may be set.`
2. **Scheme and wildcard.** Domains are plain hostnames, so write `arxiv.org` and `example.com`. A port such as `example.com:443`, or a path on a `web_fetch` domain such as `example.com/*`, would fail too. A format error gives the list name and a zero-based position, so `allowed_domains.0` points at the first item.
3. **Empty list on `web_fetch`.** The API refuses `[]` as ambiguous. For no restriction, drop the field or send `null` (`None` in Python).
4. **`max_content_tokens` of 0.** It is on the right tool, since only `web_fetch` takes it, but this cap on page content in the context must be a positive integer.

Suggested `configs`:

```python
"configs": [
    {"name": "web_search", "allowed_domains": ["arxiv.org", "example.com"]},
    {"name": "web_fetch", "max_content_tokens": 50_000},
]
```